**Q: Done: a spreadsheet labeling every input to our Claude prompt as fixed, per-session, per-turn or per-request. What's left before caching is set up properly?**

Three steps remain for Claude API prompt caching.

First, check that the rendered order matches the stability order. The request renders as `tools`, then `system`, then `messages`, and stable content must physically precede volatile content in that sequence.

Second, place breakpoints at the stability boundaries. A breakpoint is a `"cache_control": {"type": "ephemeral"}` marker on a content block, and it ends a cached prefix. The last block of a shared system prompt is a typical spot.

Third, audit for silent invalidators: anything that alters the prefix bytes unnoticed, such as an interpolated timestamp, a reordered JSON key or a differing tool list.